**Q: My script crashed and I lost the IDs of the Message Batches I'd sent to Claude. If I list them in Python with `limit=20`, will I see only 20?**

You will see all of them, provided that you iterate the result directly. This loop prints each batch's ID together with its status:

```python
import anthropic

client = anthropic.Anthropic()

for batch in client.messages.batches.list(limit=20):
    print(batch.id, batch.processing_status)
```

The Anthropic Python SDK auto-paginates this iteration: when the first page runs out, the loop carries on into the following pages until no batches remain. Avoid indexing into `.data`, since that gives the current page alone. Once you have an ID back and its `processing_status` is `"ended"`, read the output with `client.messages.batches.results(batch.id)`. Results stay available for 29 days after the batch's creation.